**Checking whether thinking can be turned off**

Turning thinking off on a Claude request is something a client can check in advance through the beta Models API. The capability entry reads false in precisely the case where the model answers that setting with a 400. A model with no thinking support at all reports true. Even a true value leaves room for rejection on different grounds, for example when the request's effort level is one the model disallows with thinking off. The thinking type in question, and its key in `BetaThinkingTypes`, is `disabled`.